**If I rescue `APIConnectionError` in my Ruby Claude client, do timeouts slip past? I also want to log the real reason.**

Timeouts are caught by that clause, because in the Anthropic Ruby SDK `APITimeoutError` is a subclass of `Anthropic::Errors::APIConnectionError`. For the reason, read `cause` on the rescued error. It holds the underlying exception, which tells you why the connection failed or timed out.

```ruby
anthropic = Anthropic::Client.new

begin
  anthropic.messages.create(
    max_tokens: 1024,
    messages: [{role: "user", content: "Hello, Claude"}],
    model: :"claude-opus-5-6"
  )
rescue Anthropic::Errors::APIConnectionError => e
  warn "#{e.class}: #{e.cause.inspect}"
end
```

The log line shows which error class was raised and the exception beneath it.